Picture a weather lookup that Claude requested just before refusing a turn, with no tool result ever recorded for it. Another model then took over, so a `fallback` block now follows the lookup in the same `assistant` message. Running the lookup at this point is a mistake. Both conditions hold: the call has no result, and it comes earlier than the `fallback` block. The Claude API passes over it, and the application leaves it unexecuted. Resumable Messages, which is in beta under the header `resumption-2026-10-08`, refers to this as a skipped call.